**Rolling back code that Claude wrote for a Softr page**

A user who wants to return to an earlier version of custom code on an app page can do so in Softr, because each version of the custom code block is saved. Claude writes such a block for the user, and it can go on any page of the app. This ability is part of the Softr connector listed in the Claude marketplace.